The "Update" button next to Claude for iOS, in the App Store's pending updates, updates the app to the newest version. You reach it by opening the App Store, tapping the "My Account" button or your photo at the top of the screen, and scrolling down. With Claude for Intune, the managed version of Claude for iOS for Enterprise plans, the IT team controls when the app updates if the organization installed it through Intune.